Paying for Claude Pro, Max, or Ultra through Apple's App Store doesn't prevent moving chats and projects into a Team or Enterprise organization. A subscriber invited to a Team picks "Bring my work to [your organization]" while joining. Otherwise the route is Settings > Account > "Move to [your organization]," using Claude on the web or Claude Desktop. Until the App Store plan is over, these subscribers aren't offered "Start fresh," the option that closes a personal account without moving anything.